A Python MCP server that should be available in all your Claude Code projects is added at user scope, and its start command then gets run from whichever project folder you open. Two choices make it folder-independent. First, give the server file's full path. Second, have the MCP Python SDK installed in a temporary environment, which leaves the open project untouched and requires nothing from it; `uvx` does this. In the `--from` value, `[cli]` brings in the SDK's command-line tools and `==2.4.0` holds the SDK at the version that was tested.

```bash
uvx --from "mcp[cli]==2.4.0" mcp run /path/to/server.py
```